Kofi inherited a virtual auction site whose video never starts, and the console shows no error to chase. The previous developer scattered the setup calls across several functions.

Order is the thing to check. According to the Zoom plugin's reference, the Zoom Video SDK for Web has a strict lifecycle, and violating it causes silent failures. The five steps are to create the client, initialize it, join the session, get the media stream, and start media:

```javascript
const client = ZoomVideo.createClient();                       // 1
await client.init('en-US', 'Global', { patchJsMedia: true });  // 2
await client.join(topic, signature, userName, password);       // 3
const stream = client.getMediaStream();                        // 4
await stream.startVideo();                                     // 5
await stream.startAudio();                                     // 5
```

The third argument of `init` is an options object, here `{ patchJsMedia: true }`. Kofi should trace the calls and confirm they run in this sequence, with each `await` in place.